Managing token usage and reasoning in the middle of a job is possible in Claude Code because the effort level can be switched while the same task is under way. Anthropic mentioned this on April 16, 2026 alongside its advice for upgrades: an effort setting carried over from an older model should not be assumed to fit, and trying different levels is the recommended course. The upgrade in question was the move to Claude Opus 4.7.